Delegation, Description, Discernment, and Diligence are four skills that interlock, and together they make up fluency in working with AI systems. Each name begins with the letter D, and the model that groups them is known as the 4D Framework. Anthropic also calls it the AI Fluency Framework. A learner meets all four in the Claude Academy course AI Fluency for Creative Work.